An elevator maintenance company has recovered a lost folder from backup on the second of its two machines. The company supplies its own server certificate, so two instructions seem to fit, and the developer of the fault-log assistant can't tell which wins.

After `data/` is restored for a Claude Enterprise MCP tunnel on Docker Compose, the server certificate may be expired, and the first matching case applies:

1. **Your own server certificate:** copy in the current one.
2. **An added host:** copy the certificate from the first host.
3. **The first host:** renew it from the deployment directory.

```bash
docker compose run --rm -T setup renew-cert --output=dir:/data --renew-before=720h
```

The company matches case 1 and stops there, even though the machine is also an added host. The renewal command is for a first host that doesn't use its own server certificate. Both containers are then created again.